A failed request with no response body, together with a console error naming the origin, is how a CORS block looks in the Claude Office add-in. Seeing it means looking from within the taskpane, where the add-in's fetches take place. The claude-for-msft-365-install bootstrap guide describes attaching via Safari's Develop menu on Mac, or using right-click → Inspect on Windows, and then finding the request in the Network tab of the browser devtools.